**Should several Okta apps reuse one rule?**

Reusing a single configuration for all of an organization's Okta service apps may look like less setup, but it is discouraged when federating Okta to the Claude API. A reporting service and a deployment tool that are registered as two service apps have two different Client IDs, and each should be admitted separately, with `subject_prefix` set to its own full ID. In Workload Identity Federation terms, the count is one federation rule for each Okta service app.